One cleanup task survives even the simplest Claude Enterprise MCP tunnel correction, where the domain or ID was wrong but no other tunnel was ever involved. List the setup tokens that you obtained for the correct tunnel, leave out any that were revoked earlier, and ask an Owner to revoke each one that remains. In claude.ai, the Owner finds them on the correct tunnel's page, under **Setup tokens**. This is step 1 of the cleanup, and it is always done.